**Q: What verdicts can tres-rollup-review give a proposed rule? Does overlap kill it?**

In Mode A, the pre-create gate invoked by tres-rollup-rules, the TRES Finance plugin's tres-rollup-review skill gives each candidate rollup rule exactly one of three verdicts:

- **PASS**: the rule is clean and ready to propose, reported with the exact sub-transaction and parent-transaction count.
- **DROP**: the rule matches 0 sub-transactions and must not be created.
- **FIX**: the rule has a config problem, stated with the exact change. Examples are "minAmount > maxAmount" and a `recipientIdentifier` on an INFLOW rule that should be `senderIdentifier`.

Overlap does not kill a candidate. The skill reports overlaps as notes, not as DROP or FIX.